`client.messages.batches.retrieve()` in the Anthropic TypeScript SDK fetches the current state of a batch in Claude's Message Batches API. Calling it repeatedly with the batch's `id` is how a program waits for completion, which is signaled by `processing_status === "ended"`. Here `messageBatch` is the object returned at creation, and the loop sleeps 60 seconds between calls.

```typescript
let batch;
while (true) {
  batch = await client.messages.batches.retrieve(messageBatch.id);
  if (batch.processing_status === "ended") break;
  await new Promise((resolve) => setTimeout(resolve, 60_000));
}
```